Priya is writing a TypeScript switch statement for a desktop automation prototype and wants to be sure it covers every mouse, keyboard and screen action the model could request. The Claude Messages API reference (`/v1/messages`) gives the full list through `ComputerToolUseBlock`, a union of 17 tool-use block types, one for each computer action. Each block identifies its action in the `name` field, so her switch needs one case per name:

```
key, hold_key, type, cursor_position, mouse_move,
left_mouse_down, left_mouse_up, left_click, left_click_drag,
right_click, middle_click, double_click, triple_click,
scroll, wait, screenshot, zoom
```

The type names follow the actions. `hold_key` corresponds to `ComputerHoldKeyToolUseBlock`, and `zoom` corresponds to `ComputerZoomToolUseBlock`. If Priya counts fewer than 17 cases, at least one member of the union is unhandled.